**Detecting a lost result in the TypeScript Agent SDK**

Suppose an app receives results numbered 0, 1 and 3. Result 2 never arrived, and the app can tell because Claude Code numbers every result the process writes in delivery order, starting from 0, and a failed write still consumes its number. Successful results and error results share this one sequence. The number is the `result_index` field of `SDKResultMessage`, which the TypeScript Agent SDK provides from v0.3.268 onward.